A buyer asks a job shop for prices at several order sizes, and the junior estimator is unsure whether one unit cost can serve for all of them. The quote-build skill in the Claude for Manufacturing plugin does not carry one setup figure across sizes. It tells Claude to build the job's cost from six elements: material, labor, machine, setup, outside processing and tooling. Setup is then re-amortized at every quantity break, meaning that it is spread afresh over each quantity being priced. Setup time and run time are kept apart in the machine hours for each operation.

Margin gets its own line and is, in the skill's words, "Never buried." The estimator can thus distinguish the built-up cost from the margin applied to it, which fits the skill's aim of tracing every number to where it came from.